**Q: Our ERP exports sometimes go weeks without refreshing, and I can't always pull PO history. What will supplier-quote-request tell me in those cases?**

It is written to state each gap openly. The skill, from the Claude for Manufacturing plugin, builds a demand picture for suppliers out of history, open demand and forecast volume. When usage history is stale or the export hasn't refreshed, Claude is directed to give the time window the data covers and its as-of date, so an old demand picture is not passed off as current.

Missing purchase-order history removes the current price used for comparison. The supplier-quote-request skill says to report that no current price is available rather than source blind to what the plant is paying today.